Can a team drop its bucket to simplify operations and keep the same safeguards program on its Claude workspace? It can't, because the bucket in the team's own cloud account is a condition of staying in the program. As soon as the workspace gives up customer-owned storage, it exits Enterprise Frontier Safeguards (EFS), Anthropic's beta Zero Data Retention offering. Check what happens to your data and the order of the steps before making that change.